**Q: What sections will I find in a science lesson plan made with Anthropic's K-12 planning skill, and do they change by grade?**

The sections stay the same across all grade bands. The `k12-lesson-plan-creation` skill gives every science lesson plan seven sections, in this order:

1. At a glance
2. Three-dimensional learning targets
3. Unit storyline context
4. Vocabulary
5. Anticipated student ideas & misconceptions
6. Lesson sequence
7. If you adapt this lesson

The grade band (K–2, 3–5, 6–8 or 9–12) determines the phases inside the Lesson sequence section. A grades 9–12 plan, for example, includes a Science-Society Connection phase there.